**A breaking change with no security angle**

Marcus runs a small server project and is proposing a Model Context Protocol (MCP) change that older clients will not understand. He plans to mention the breakage in passing and delete the security heading, since he sees no risks.

Both plans conflict with the rules for a Specification Enhancement Proposal (SEP). The Backward Compatibility section is mandatory whenever a SEP introduces an incompatibility, and it has to state two things: how severe the incompatibility is, and what the migration path is. Marcus needs to describe how serious the breakage is and how existing implementations move over.

The Security Implications section stays as well. A SEP states its security implications explicitly, including when there are none, so Marcus keeps the heading and writes that the change has none.